`BatchResultsParams` and `BatchCreateParams` are params classes for Message Batches (Messages API requests processed asynchronously) in the Claude Java SDK, and each name appears in two packages. The versions in `com.anthropic.models.beta.messages.batches` belong with `client.beta().messages().batches()`. The ones in `com.anthropic.models.messages.batches` belong with `client.messages().batches()`. Since the class names are identical, the import line has to match the client path in use.

```java
// for client.beta().messages().batches()
import com.anthropic.models.beta.messages.batches.BatchCreateParams;
```